# Worked Example: Reading a ProjectRetrieveResponse

A `ProjectRetrieveResponse` is the object in which the Claude Compliance API returns detailed information about one project. The excerpt below shows some of its fields with illustrative values.

```json
{
  "name": "Example project",
  "is_coordinated": true,
  "chats_count": 5000,
  "attachments_count": 3,
  "href": null,
  "tags": {},
  "user": null
}
```

Start with `is_coordinated`. Because it is true, this project's conversations are remote sessions, whereas false would have meant chats. The project's `id` is opaque and more than one prefix is in use (`claude_proj_`, `chan_`), so it is compared as a whole string and is not used to work out the kind of project.

The `chats_count` value therefore counts remote sessions. These are counted up to 5,000, so this example sits at the limit of the count.

An empty `tags` object is inconclusive. The field maps each tag key's text to its value's text, and it is empty when tags aren't served for the project, which means that tags may still exist.

A null `user` has two possible causes. Either the creator's account has been deleted, or the creator is no longer a member of an organization the key may read. Otherwise the field gives the creator's `id`, a tagged ID, and `email_address`.

The `href` field is a URL for viewing the project in claude.ai and may be null, as it is here. The full object also carries `description`, `instructions` (the custom instructions or prompt), `created_at` and `organization_uuid`, along with `organization_id`, a tagged ID that is deprecated.